Kwame's build pipeline ends by zipping his team's Claude Code plugin and uploading it to an artifact server. There is no git repository or npm package he wants colleagues to pull from, only the zip.

The `archive` plugin source fits. It is an entry type in a Claude Code marketplace's `marketplace.json` that installs a plugin from a zip at a `url`:

```json
{
  "name": "formatter",
  "source": {
    "source": "archive",
    "url": "https://artifacts.example.com/formatter-2.0.0.zip"
  }
}
```

The `url` must use `https://`, and it can't point at a loopback, link-local, or cloud-metadata host, so Kwame can't try the entry against a server on his machine's loopback address. Inside the zip, the plugin root may sit at the top level or one directory down, so a pipeline that wraps everything in a single folder works. The download is also subject to size, timeout, redirect, and extraction limits.